While writing a thin HTTP wrapper for her logistics company, Adaeze reaches the function that retires old Claude Managed Agents agents. She has to decide which Anthropic-specific headers the function should let callers set, and what type each one takes.

For the beta Archive Agent endpoint of the Claude API, `POST /v1/agents/{agent_id}/archive`, three headers are listed, and all three are optional. `anthropic-version` is a string. `anthropic-beta` is an array of `AnthropicBeta` values. `anthropic-workspace-id` is a string.

Adaeze therefore exposes a version string, a list of beta values and a workspace ID string. For defaults she follows the documented example requests, which send `anthropic-version: 2026-10-21` and `anthropic-beta: managed-agents-2026-04-01`. Among those examples, only the one for Claude Platform on AWS sets the `anthropic-workspace-id` header.